# Worked example: reading a `read_page` tool use block

In the Claude Platform's beta Messages API, a call to a browser tool is represented by a tool use block. The block below has the shape of `BetaBrowserReadPageToolUseBlock`. Its `id` value is made up for illustration.

```json
{
  "type": "tool_use",
  "id": "example_call-1",
  "name": "read_page",
  "toolset_name": "browser",
  "input": {
    "filter": "interactive"
  }
}
```

The fields can be checked one at a time.

1. `type` is always `"tool_use"`.
2. `id` is a string that must match `^[a-zA-Z0-9_-]+$`. The example passes, since it uses only letters, a digit, an underscore and a hyphen.
3. `name` equals the tool's name, here `"read_page"`.
4. `toolset_name` is `"browser"`.
5. `input` is an object holding the tool's parameters.

Blocks for `read_network`, `right_click` and `screenshot` carry the same fields, with their own `name` and input type.

The `read_page` input offers `depth`, `filter`, `ref` and `tab_id`, all optional and nullable. This call sets only `filter`. The value `"interactive"` restricts the result to interactive elements. Removing the filter would include every visible element, and changing it to `"all"` would add off-viewport elements as well. Those two strings are the only values of the type `BetaBrowserReadPageFilter`.

One field is absent from the example: `caller`. It is optional and has the type `BetaToolUseCaller`. It records which party invoked the tool call, either the model directly or a server tool acting on the model's behalf.